**My scheduled job calls the checkpoint endpoint every time it verifies our Access Transparency log. A colleague says that's only meant for the first run. Who's right?**

Your colleague. With the transparency log (beta, served by the Compliance API), the checkpoint endpoint is how the first run obtains the latest checkpoint, the signed statement that commits to all entries so far.

From the second run onward, request a consistency proof starting at the tree size you saved previously. That response contains both the latest checkpoint and the proof that links your saved tree to it. You then check the new checkpoint's origin line and signatures, and use the proof to confirm that the log was only appended to.